The 1M context window for Claude Opus 4.6 became a default part of Claude Code on the Max, Team, and Enterprise plans in version 2.1.75, released March 13, 2026. A context window is the amount of material a model can hold in view at once. Before that release, the 1M window for Opus 4.6 required extra usage. The change named only those three plans and only Opus 4.6.